Strict tool calls, meaning calls to Claude API tools with `strict: true`, are handled in a specific way at an early stop. A call that doesn't match its schema is left out of the response, and so are the calls after it. On a streamed response, the block for that call can stay open. For this reason an application runs tools only when `stop_reason` is `tool_use`.